`UserPromptSubmit` hooks in Claude Code changed their timing in version 2.1.299 (October 14, 2026): they began running before a skill or custom slash command expands. As a result, a hook that blocks the prompt also stops the shell commands embedded in that skill or command. A `UserPromptSubmit` hook defined in a skill's own front matter was affected too, and it first runs on the prompt after the one that invokes the skill.